A sales manager is about to board a long flight and wants a dashboard under way while his laptop is shut and his phone is off. Claude Duet, Anthropic's app in which Claude works as a proactive agent, can keep going in that gap. It has a virtual machine, meaning a computer of its own that runs apart from the user's devices, and that machine has its own browser. For this reason Claude Duet doesn't require the user's laptop or phone to be on. The manager describes the task in a short message before boarding. Claude Duet then works out which apps to use and what steps to take, and does so in the background. He receives a notification when the task is complete or when it needs his review.